Code that parses a successful API key lookup from Anthropic's Admin API can be modeled on the example 200 response. There, `id`, `name`, `key_type`, `status`, `type` and `partial_key_hint` are strings, `created_at` and `expires_at` are timestamp strings, and `created_by`, `principal` and `scope` are nested objects. Together these fields form the `APIKey` object that the Retrieve API Key endpoint, `GET /v1/organizations/api_keys/{api_key_id}`, sends back when called with an Admin API key.